**Q: Does sending `allowed_hosts` on a Claude Tag credential update append to the existing hosts? And are wildcards OK?**

It does not append. In the Claude API's beta Update Bundle Credential request, `allowed_hosts` gives the hosts that Claude Tag sends the credential to as the whole list, so include every host you want to keep. The list takes 1 to 100 entries. Each entry is either a hostname or `*.` followed by a domain:

```json
"allowed_hosts": ["api.example.com", "*.example.org"]
```

Leaving `allowed_hosts` out of the body keeps the current hosts. If the new list lets the credential match requests that it did not match before, the request must also include the secret.